A regional sales manager types "Analyze customers" into Claude, which is connected to the company's Databricks workspace, and the answer is not the ranked list she had in mind. The fix is in the prompt. With Claude's Databricks integration, be specific about the data you are looking for.

In place of "Analyze customers", start with "Show me our top 20 customers by…" and finish the sentence with the measure you care about, such as revenue last quarter. That version names the records, the count and the ranking. Claude passes plain-English questions to Genie, the Databricks interface that translates them into SQL using your table structures, column names and relationships, so a precise request describes the query that needs to be built.